**New to this plugin. After Brand Voice finds our materials, do I have to collect the documents myself and feed them in to get guidelines?**

No manual gathering is needed. In Tribe AI's Brand Voice plugin for Claude Cowork, the discover-brand agent does the searching and returns its discovery report via the Task tool, the same tool used to launch that agent. The discover-brand skill then tells Claude to pass the report directly to the guideline-generation skill as structured input. That handoff replaces the need for users to gather sources by hand: the report built from platforms like Notion, Confluence or Google Drive becomes the material from which brand guidelines are generated.